**Troubleshooting: a feature seems to be missing from the Claude Desktop Code tab**

The Code tab is Claude Code inside the Claude Desktop app. The symptoms below are expected differences from the Claude Code CLI or from an editor, and each has a route forward.

**Symptom: `/ide` replies with `isn't available in this environment`.**
Built-in commands that open an interactive panel in the terminal behave differently in the Code tab, and some of them return this reply. Run the command from the standalone CLI.

**Symptom: `/config` opens a settings window.**
In the Code tab, `/config` leads to **Settings > Code** or **Settings > Claude Code**. To manage permission rules and configuration, edit the settings files directly or use the CLI.

**Symptom: Code Mode is on in settings, yet the session doesn't use it.**
Code Mode is experimental, and Desktop sessions start without it regardless of that setting. It works only when the CLI runs in a terminal.

**Symptom: no completions appear while typing code.**
Desktop has no inline, autocomplete-style code suggestions. Describe the change in a prompt and Claude makes explicit code changes. What Desktop can suggest is the next prompt, after Claude has replied.

**Symptom: Claude can't set up an agent team.**
An agent team is a coordinated group in which Claude, as lead, assigns tasks to teammates from a shared task list. The feature belongs to the CLI and isn't in Desktop. Use dynamic workflows for multi-agent work inside a single Desktop session, or let Claude message and manage your other sessions directly.